**What kind of studios buy from Sett, and why wouldn't they just hire an agency?**

Many of them already had. In Anthropic's case study, Sett's customers are game studios that spend hundreds of thousands to millions of dollars each month on user acquisition, running campaigns across Meta, AppLovin, Unity and Google. They need dozens of playable ads (interactive mini-game advertisements) every month just to learn which concepts perform well enough to justify scaling ad spend behind them. These studios had tried agencies and had tried scaling their internal teams. Neither approach solved the core problem, which was producing enough creative diversity to find winners consistently.